**A newly added tool works, but its async result gets a 404**

A custom tool introduced in the middle of a Claude Messages API conversation is allowed to have async calls, yet its results can be rejected if the conversation runs on a message thread. Both a running result and a late result for such a tool are expected to produce a 404 error coded `thread_not_found`. The cause is how the tool was defined: through a `tool_addition` block from the beta mid-conversation tool changes feature.